# Questions and Answers: What Belongs in an Agent Skill?

**What should the instructions in a skill's `SKILL.md` file concentrate on?**
They should cover what the agent wouldn't know without the skill: conventions specific to the project, procedures specific to the domain, edge cases that aren't obvious, and which particular tools or APIs to use.

**What can be left out?**
General knowledge can be omitted. An agent needs no explanation of how HTTP works, what a database migration does or what a PDF is.

**What does that look like in practice?**
A section on extracting PDF text is too verbose if it begins by describing the file format. A better one opens with the instruction "Use pdfplumber for text extraction. For scanned documents, fall back to pdf2image with pytesseract." and follows it with a brief Python example:

```python
import pdfplumber

with pdfplumber.open("file.pdf") as pdf:
    text = pdf.pages[0].extract_text()
```

**How do I discover what the agent doesn't know?**
A real task done in conversation with the agent exposes it. Note each correction you made, such as "use library X instead of Y," and each project fact, convention or constraint you had to provide. Record the steps that worked and the input and output formats as well.

**Will my first draft have the right content?**
Usually it will need refinement. Run it on real tasks, feed back all the results and not merely the failures, and ask what could be cut, what was missed and what triggered false positives.